# Review: four cleanup commands run through Claude Code's PowerShell tool

A developer plans to have Claude run these commands in Claude Code v2.1.283 or later, with the PowerShell tool enabled and its deletion checks at their defaults:

```powershell
Remove-Item $dir/*
cmd /c del /q dist\*
cmd /c del /q C:\*
cmd /c rd /s /q "C:\$name"
```

**Line 1 is denied.** `Remove-Item` cannot take a wildcard target: a bare `*`, or anything ending in `/*` or `\*`. A glob beneath a shell variable counts too. Claude Code refuses it in all permission modes with no prompt, and the `auto` mode classifier, which otherwise reviews actions on your behalf, never receives it.

**Line 2 is not denied by the `cmd` check.** Wildcards are judged differently here. For `rd`, `rmdir`, `del`, and `erase` under `cmd`, a trailing wildcard stands for the folder it would empty. In this case that folder is `dist` inside the project.

**Line 3 is denied.** By the same reading, `C:\*` stands for `C:\`. A drive root is a system path, along with the filesystem root, the top-level directories of those roots, and the home directory. From v2.1.283, those four `cmd` built-ins are denied on system paths by default, in every mode and without asking.

**Line 4 is denied.** The author expects `$name` to narrow the target to one folder. Claude Code treats a PowerShell variable that follows literal text as empty in a `cmd` target, so what remains is `C:\`, and the system-path denial applies.